Sending more than 200k input tokens to Claude Opus 4.6 on February 5, 2026 meant using a beta capability and paying long context pricing. Claude Sonnet 4.5 and Claude Sonnet 4 already had that beta, and Claude Sonnet 4.6 launched with it on February 17, 2026. On March 13, 2026, Sonnet 4.6 and Opus 4.6 moved to standard pricing with no beta header. The capability was the 1M token context window.